**I've just finished my first notebook for anthropics/claude-cookbooks and I'm a bit stuck on the write-up. Is it enough to say "adds a new notebook" in the PR description?**

No, that falls short of what the repository's pull request template asks for. The Description section of `.github/pull_request_template.md` in anthropics/claude-cookbooks tells contributors: "Provide a clear and detailed description of your changes." Because yours is a cookbook contribution, a second instruction applies as well: "For cookbook contributions, explain what the cookbook demonstrates and why it's valuable."

So your description needs to cover the changes in detail, state what the notebook shows, and say why that is worth having. Detail matters here, since the template's closing note says that pull requests lacking sufficient detail may be closed.